The `read:org_audit` scope isn't what you select when replacing a key that has it with a key under Centralized Management, created on admin.claude.com to work across all organizations under a parent organization. Select these four scopes instead:

* `read:compliance_activities`
* `read:compliance_user_data`
* `read:compliance_org_data`
* `read:rbac_groups`

If the program reads members, invites, or custom roles, also create a `read:members` key in each organization.